**How failures surface in the Anthropic Java SDK**

The releases of November and early December 2026 made error reporting in the Anthropic Java SDK more specific in three ways.

The first is the exception class. On 2026-11-04, version 3.5.0 introduced classes for HTTP statuses and for API error codes. Six statuses that had been thrown as `UnexpectedStatusCodeException`, namely 408, 409, 412, 413, 431 and 499, received their own classes.

The second is the information an exception carries. `AnthropicServiceException` gained `type()`, `errorCode()`, `errorDetails()`, `apiMessage()`, `requestId()` and `workspaceId()` in that same version, which also brought error details types and additional error type values.

The third is the list of named errors, which kept growing. `sandbox_egress_restricted` was added to Admin API write methods in 3.7.0 (2026-11-09) and extended to Admin API plugin methods in 3.11.0 (2026-11-19). Version 3.12.0 (2026-11-20) added `image_dimensions_too_large`. Version 3.15.0 (2026-11-30) contributed `api_key_requester_unconfirmed` for the Admin API and `user_profile_cleared` for workspace updates. The code `storage_not_ready` followed in 3.16.0 (2026-12-01), a release that also added support for Claude Managed Agents on Amazon Bedrock and, as a performance improvement, derived the JSON schema of an output or tool class a single time.

One failure arises from the client's own lifecycle. Version 3.12.0 changed shutdown so that closing the client makes any async call still in flight fail with `RejectedExecutionException`.